Marisol runs operations for a small architecture firm. She has just installed a plugin so that Claude can work with her team's Zoom meetings, and she wants a quick way to know the setup is sound before relying on it.

The partner-built Zoom plugin in Anthropic's knowledge-work-plugins GitHub repository includes a document for this. Its zoom-mcp RUNBOOK, in `partner-built/zoom-plugin/skills/zoom-mcp`, is titled "5-Minute Preflight" and is a diagnostic checklist to run before using the Zoom MCP server, the connector through which Claude reaches Zoom.

The checklist asks four questions in order:

1. Is the token exported for the bundled connector?
2. Is tool discovery working, meaning the client can see the server's tools?
3. Does the token carry the correct OAuth scopes (permissions)?
4. Are Zoom's AI Companion features enabled?

A table of quick fixes for common errors follows the four checks.